A manufacturer reaches Claude through Microsoft Foundry and has packaged its maintenance checklists and scripts for Claude to use. A developer now plans a nightly job that pulls each uploaded revision back down as a backup.

The packages are custom Agent Skills, folders of instructions, scripts, and resources managed through the Skills API. Two Foundry limits shape the plan. Skills are stable on Microsoft Foundry only for deployments hosted on Anthropic, so the developer should confirm that the deployment is of that kind. Also, Foundry does not support the skill version download endpoint:

```
GET /v1/skills/{skill_id}/versions/{version}/content
```

The nightly job cannot be built on that call in Foundry. A simple alternative is for the team to keep its own copy of each Skill folder that it uploads.